**Version 2.1.110 of Claude Code capped non-streaming fallback retries. I assume that cap stayed in for the next release?**

It did not. Claude Code 2.1.111 reverted the cap that v2.1.110 had placed on non-streaming fallback retries. Anthropic's changelog gives the reason: the cap "traded long waits for more outright failures during API overload." In other words, limiting the retries shortened the waiting, but more requests failed outright when the API was overloaded, so the change was undone in 2.1.111.